During a university hackathon, 80 spectators open a page that follows one coding agent's progress live from a single server. Latecomers get a `429` error, and people who watch through a long quiet stretch find their feed closed.

Each symptom matches a setting on a self-hosted Claude Managed Agents server. `limits.max_streams_per_session` (`CMA_LIMITS__MAX_STREAMS_PER_SESSION`) caps the event streams that clients can hold open for one session and its threads, counted on each server. The default is `64`, one more stream at the limit returns `429`, and `0` means no limit.

The closed feeds come from `limits.event_stream_idle_timeout` (`CMA_LIMITS__EVENT_STREAM_IDLE_TIMEOUT`). The server closes a client's event stream after that long without an event, `10m` by default. The organizers can lengthen this timeout, but it must stay greater than zero, so `0` doesn't disable it.